# Pairing Session: "How Much of This Do We Rewrite?"

*Marta maintains a Java service and Dev maintains a Go service. Both call the first-party Claude API and are moving to Claude Platform on AWS.*

**Dev:** I blocked out a week to rewrite the request code.

**Marta:** You won't be rewriting request code. The change is in how the client gets constructed. After that you use it just as you use the first-party client. In Python terms, `client.messages.create(...)` and `client.beta.sessions.*` stay as they were under `Anthropic()`, with the same bare model IDs such as `claude-opus-5-6`.

**Dev:** Show me yours.

**Marta:** Java keeps `AnthropicOkHttpClient` and gives its builder a backend:

```java
import com.anthropic.aws.backends.AwsBackend;

AnthropicOkHttpClient.builder().backend(AwsBackend.fromEnv()).build()
```

I also added the artifact `com.anthropic:anthropic-java-aws`. It sits next to `anthropic-java`, and their versions have to match.

**Dev:** So I need an extra module too?

**Marta:** No. What `go get github.com/anthropics/anthropic-sdk-go/v2` installs already contains an `aws` subpackage:

```go
import anthropicaws "github.com/anthropics/anthropic-sdk-go/v2/aws"

anthropicaws.NewClient(ctx, anthropicaws.ClientConfig{})
```

The AWS region and the Claude workspace ID must still be available, because neither has a default. My environment sets `AWS_REGION` and `ANTHROPIC_AWS_WORKSPACE_ID`.

**Dev:** Will we wait longer for new API features once AWS is in the path?

**Marta:** Anthropic operates this service itself, which is why its API surface has same-day parity with the first-party API. Some individual features are exceptions, so let's list the ones we depend on and check their availability on this platform first.